Marisol sells handmade ceramics and pays to promote them on Pinterest. She wants help from Claude across many parts of her advertising, but she wants analysis only and does not want a tool that makes edits.

Pinterest Ads Optimizer - Automations.app fits that request. It is a plugin listed in the Claude marketplace on claude.com, and it offers 12 Pinterest Ads skills, all described as read-only. Together the skills cover campaign audits, creative, keywords, Shopping, Performance+, attribution, budget pacing and testing.

To get it, Marisol opens the listing at claude.com/marketplace/plugins/pinterest-ads-optimizer-automations-app and selects "Add to Claude". Among the included skills are pinterest-ads-campaign-audit for checking campaigns against a business objective and pinterest-ads-budget-pacing for reviewing how a budget is being spent.